cubic, a code review platform that uses Claude, expects the traditional boundaries between writing and reviewing code to blur as AI changes development workflows. Anthropic's case study on cubic notes that AI is enabling more people to write code, including non-developers, which increases the need for effective review tools. The company believes code review will remain essential even as AI becomes more sophisticated, because software development requires collaboration and shared understanding across teams.